Whole US dollars are the unit in which a customer enters an app's spend cap while approving it for Linked billing, so a monthly cap of $200 fits and one of $199.50 doesn't. The field begins blank. A customer who prefers not to enter a figure clicks **Continue without a limit**, then confirms. Both paths are on the approval screen named **Set a monthly spend limit**. Linked billing, where the customer's Claude organization pays for the app's usage, is a Claude API beta.